**Short runbook: EFS for employees at a company that serves Claude to customers**

*Steps, in order, please.*

Enterprise Frontier Safeguards (EFS, in beta) reaches your internal organization, the separate organization for staff use of Claude, in three steps:

1. Create or link the internal organization in the Verification Portal. Either way, its link to the organization that carries your customers' traffic is permanent.
2. If the portal says it copies zero data retention (ZDR) to the organization you create, wait until Legacy ZDR is on there. Requests sent earlier are retained, and setting up EFS too soon stops the copy.
3. Set up EFS in a new workspace of the internal organization.

This route applies to companies that offer EFS to their own customers on Claude Platform.